**What are the exact tool names exposed by AccuWeather's plugin for Claude?**

The Claude marketplace listing for the AccuWeather® plugin shows nine tools:

```
widgets-current-claude
widgets-daily-claude
widgets-gov-alert-map-claude
widgets-historical-claude
widgets-hourly-claude
widgets-map-claude
widgets-minutecast-claude
widgets-search-claude
widgets-todayTonightForecast-claude
```

Every one of the nine names begins with `widgets-` and ends with `-claude`. Eight of them are written entirely in lowercase. The exception is `widgets-todayTonightForecast-claude`, whose middle part is in camel case, with a capital T in "Tonight" and a capital F in "Forecast." The tool `widgets-gov-alert-map-claude` is the only one whose middle part has several hyphenated words, and it is a separate tool from `widgets-map-claude`. AccuWeather® is the plugin for hyper-local forecasts and alerts that these tools belong to.